`metadata.user_id` is a request-body field that a self-hosted Claude Managed Agents server sends or omits according to the destination of the model call. It is sent to the Claude API, to Microsoft Foundry, and to a model gateway that accepts the same requests as the Claude API. It is never sent to Amazon Bedrock, to Claude Models on Google Cloud (Google managed), or to a model gateway that takes another request format.